**Grouping a tool loop in one trace**

When an application uses the Messages tool runner in the Anthropic SDK, every request and every tool use that the runner executes is gathered under a single OpenTelemetry span. Each request contributes an `anthropic.messages.create` span, and each executed tool use contributes a tool span. The span that holds them is `anthropic.messages.tool_runner`, an `INTERNAL` span from the SDK. It nests under the application's current span at the moment the loop begins, or stands without a parent when nothing is current.